**`teamchatClient.start()` in the Zoom plugin's Rivet example**

`teamchatClient.start()` starts the Rivet server for a `TeamChatClient`, the Zoom Team Chat client. The getting-started pattern of the Zoom plugin, in Anthropic's knowledge-work-plugins repository, awaits it after the webhook event handler has been registered. The awaited result is stored in `server`, and the example then logs `server.address()`.

```javascript
teamchatClient.webEventConsumer.event("chat_message.sent", ({ payload }) => {
  console.log("event", payload);
});

const server = await teamchatClient.start();
console.log("rivet server", server.address());
```